**Got a real example where reading agent traces caught something the agent's own summaries didn't?**

Anthropic describes one in "Don't let infrastructure slow down your agent build" (December 14, 2026). On one of its forward deployed engineer engagements, an agent was getting cases wrong, and its summaries said only that some of the data wasn't available. The traces revealed the cause: the tool that fetched that data was failing on every call because an input key needed to be trimmed. Anthropic fixed it with one line of code. The article uses the case to show how an observability platform, which stores each run's transcript of tool calls and results, helped its engineers catch problems that would otherwise have been missed.